**Documents as message content: a textbook passage on the Claude Java SDK**

A user message to the Claude API can be a list of content blocks, and a PDF travels as one of them. The Java SDK represents it with `DocumentBlockParam`, whose builder needs to be told where the bytes come from.

Three origins are available. Base64-encoded data goes through `Base64PdfSource`, a web address goes through `UrlPdfSource`, and a document held by the Files API is named by its id with `.fileSource(id)`. The `.title(...)` call is optional.

```java
DocumentBlockParam inline = DocumentBlockParam.builder()
    .source(Base64PdfSource.builder().data(base64String).build())
    .title("My Document")
    .build();

DocumentBlockParam linked = DocumentBlockParam.builder()
    .source(UrlPdfSource.builder().url("https://...").build())
    .build();

DocumentBlockParam stored = DocumentBlockParam.builder().fileSource(id).build();
```

Whichever origin is used, the next step is identical. `ContentBlockParam.ofDocument()` wraps the document, `ContentBlockParam.ofText()` wraps the instruction, and `.addUserMessageOfContentBlockParams()` receives both in a list.

Sending the request may fail on the service side. The SDK then throws `AnthropicServiceException`, from `com.anthropic.errors`, whose `.errorType()` yields an `Optional<ErrorType>` with values such as `RATE_LIMIT_ERROR` and `OVERLOADED_ERROR`. A program can classify the failure from that value.

```java
MessageCreateParams params = MessageCreateParams.builder()
    .model("claude-opus-5-6")
    .maxTokens(16000L)
    .addUserMessageOfContentBlockParams(List.of(
        ContentBlockParam.ofDocument(stored),
        ContentBlockParam.ofText(TextBlockParam.builder().text("Summarize this").build())))
    .build();

try {
    client.messages().create(params);
} catch (AnthropicServiceException e) {
    e.errorType().ifPresent(type -> System.out.println("Error type: " + type));
}
```